**Claude for PowerPoint: chart selection**

Claude for PowerPoint picks a chart that fits the user's data. Anthropic stated this in the changelog entry titled "Claude for PowerPoint now builds slides in parallel," where chart selection appears next to two other behaviors: following the look and conventions of the deck or template being added to, and starting from the user's templates.